The Code of Conduct of Anthropic's GitHub repository anthropics/k12-teacher-skills leaves enforcement to the project maintainers. They determine whether a participant who violates the code is warned, temporarily banned or permanently removed from project participation, the three consequences that a violator may face. Maintainers are accountable as well: those who do not follow the code, or who do not enforce it, may face the same consequences.